**Q: I'd like to name my Claude Code plugin marketplace `agent-skills`. Is that taken, and what other official names should I avoid?**

It's reserved. Claude Code treats these as official marketplace names: `claude-code-marketplace`, `claude-code-plugins`, `claude-plugins-official`, `anthropic-marketplace`, `anthropic-plugins`, `agent-skills`, `anthropic-agent-skills`, `life-sciences`, `knowledge-work-plugins`, `claude-for-legal`, `claude-for-financial-services`, `financial-services-plugins`, `first-party-plugins`, and `claude-tag-plugins`.

There is one exception. A marketplace may use one of them when its marketplace source, the object that says where Claude Code fetches the marketplace file, is a `github` or `git` source under `github.com/anthropics/`. If yours comes from anywhere else, set a different `name` in `marketplace.json`.